A software vendor sends two kinds of customer traffic to Claude from one organization: clinic notes that contain protected health information (PHI) and general office drafting that doesn't. The developer considers adding another workspace to separate them before offering safeguards.

Keeping PHI out of Enterprise Frontier Safeguards (EFS) calls for a split at the organization level, with two organizations for customers' traffic:

* The **current organization** goes on carrying the traffic with PHI and doesn't get EFS.
* A **second organization** carries the traffic without PHI. It's set to **Customer use** and is separate from the vendor's internal organization.

In this product, the clinic notes stay where they are and the office drafting goes to the second organization. EFS setup and customer onboarding happen there, after the terms are accepted.